**Q: I monitor a Claude Code self-hosted runner orchestrator. Can I separate queue waits of re-opened sessions from new ones, or see when a session never got a runner?**

A: Claude Code 2.1.328 added an orchestrator metric for each question:

```
claude_code_self_hosted_orchestrator_session_queue_wait_by_reason_seconds
claude_code_self_hosted_orchestrator_sessions_given_up_total
```

The first was added to the orchestrator's `/metrics` so that a re-opened session's wait can be told from a new session's wait. The second counts how often Anthropic gave up starting a runner for a session, and it breaks that count down by cause.